**Reining in hands-off approval modes and scheduled runs**

*"I just became owner of our Claude Team org and would like less running unattended. Which switches matter?"*

Three settings in Organization settings > Capabilities apply to the unified Claude experience here, and each does something different when turned off:

- **Allow "Skip all approvals" mode:** users can't choose "Skip all approvals" for scheduled tasks and the built-in browser.
- **Allow "Automatically approve" mode:** "Automatically approve" no longer appears in users' mode selector.
- **Scheduled tasks:** scheduled tasks that run remotely are disabled for the organization.

The first two remove approval options from what users can pick, while the third stops remote scheduled tasks altogether.